# Code review: the "Remove chat" handler

**Context:** a pull request for a desktop app that uses the Claude Agent SDK for Python (`claude-agent-sdk` 0.1.51 or later) to manage conversation history.

```python
from claude_agent_sdk import delete_session

def on_remove_chat(session_id: str, project_dir: str) -> None:
    delete_session(session_id, directory=project_dir)
```

**Comment 1: this is a hard delete.** `delete_session()` takes the transcript file away. For a button that users can click by accident, a soft delete is usually the safer default. A soft delete keeps the file, marks the session with a tag such as `"__hidden"`, and leaves tagged sessions out of the sidebar.

```python
from claude_agent_sdk import list_sessions, tag_session

def on_remove_chat(session_id: str, project_dir: str) -> None:
    tag_session(session_id, "__hidden", directory=project_dir)

def sidebar_rows(project_dir: str):
    return [s for s in list_sessions(directory=project_dir) if s.tag != "__hidden"]
```

**Comment 2: tagging costs little.** `tag_session()`, like `rename_session()`, adds a metadata entry to the end of the transcript. The latest call is the one that counts, so an "Undo" action can call `tag_session()` again with `None` to clear the tag. A session carries one tag string, so `"__hidden"` supersedes an earlier tag such as `"favorite"`.

**Comment 3: keep the hard delete for cleanup.** It fits the script that empties our demo project directory. This loop removes every session there, forks as well as originals, and each iteration removes a transcript file:

```python
from claude_agent_sdk import delete_session, list_sessions

for s in list_sessions(directory=DIR):
    delete_session(s.session_id, directory=DIR)
```

Check that `DIR` points at the demo directory before running it.

**Verdict:** changes requested.